**Q: Got a marketplace ID. How do I fetch just that one from the Claude API?**

Use the Get Plugin Marketplace endpoint, which retrieves a plugin marketplace by its ID. Put the ID in the path in place of `{marketplace_id}`:

```
GET /v1/organizations/plugin_marketplaces/{marketplace_id}
```

The HTTP method matters on this path. A `GET` retrieves the marketplace, while a `POST` to the same path is the Update Plugin Marketplace endpoint, which sets the default installation setting of one of the organization's own marketplaces. Dropping the ID and calling `GET /v1/organizations/plugin_marketplaces` gives you the list of marketplaces instead, newest first.